Ingrid is writing a client that speaks Claude Code's control protocol directly. She needs to know, on connecting, which approval questions are still waiting for an answer. She searches the initialize payload and finds nothing.

She is looking one level too deep. In the control protocol that the TypeScript Agent SDK uses, the control-response wrapper for a successful `initialize` carries a `pending_permission_requests` array. It sits on the wrapper itself, not inside the `SDKControlInitializeResponse` payload.

The array lists the permission requests that this Claude Code process has issued and not yet resolved. Each entry is a complete `control_request` message shaped `{ type: "control_request", request_id, request }`, the same shape the session streams for permission requests while running, so Ingrid can reuse her existing parser. The array is guaranteed to be present on Claude Code v2.1.268 or later, and earlier versions could omit it.